Something needs changing in the workspace behind a hotel chain's guest-messaging assistant, and nobody remembers which colleagues administer it. Asking around in chat produces three conflicting answers.

The Admin API can list a workspace's members along with the role that each holds there. In Python, pass the workspace's `wrkspc_...` ID as the first argument:

```python
client = anthropic.Anthropic()

members = client.organization.workspaces.members.list(
    "wrkspc_01JwQvzr7rXLA5AGx3HKfFUJ", limit=10
)

for member in members:
    print(f"{member.user_id}: {member.workspace_role}")
```

Each line pairs a `user_id` with a `workspace_role`, such as `workspace_developer` or `workspace_admin`. The loop fetches more pages as needed, so `limit=10` is only the page size and everyone is printed. To put email addresses next to the IDs, match them against `client.organization.users.list`, whose items include `id` and `email`. The default client reads an Admin API key from `ANTHROPIC_API_KEY` or an access token from `ANTHROPIC_AUTH_TOKEN`.